**Q: I was told every self-hosted Claude Code runner needs `--retire-at` or it loses work on shutdown. Our platform stops processes with `SIGTERM`. Do I have to add it?**

Not for a kill that delivers `SIGTERM`. In a Claude Code self-hosted environment (public beta on Team and Enterprise plans, off by default), how your infrastructure stops a runner decides whether `--retire-at` is needed. On `SIGTERM` the runner drains with no flag required. If you set `--defer-shutdown-max-min`, it instead keeps serving the sessions it already holds.

`--retire-at` schedules a retirement time in advance. It is meant for hosts destroyed at a known wall-clock time without a signal, or with a grace period too short to drain, so confirm that your platform's grace period is long enough.